**Grading instructions as text or as a file**

Instructions for grading a defined outcome come in one of two forms. They can be written out as text, read from `text.content`, or they can point to a rubric file whose ID is read from `file.file_id`. In the Anthropic Terraform provider, both forms are nested under the read-only `rubric` attribute of `items.initial_events.user_define_outcome`, which the `anthropic_beta_deployments` data source returns.

```text
rubric
  file
    file_id   # ID of the rubric file
  text
    content   # rubric content
```